Sessions that share a filesystem need isolation from each other, and providing it is up to you when you host sandboxes for Claude Managed Agents (beta). So is controlling path permissions and clearing out stale memory data. Stale data appears if a worker exits before its teardown runs, since the working copy of the session's memory store then stays where it was. The location to secure and clean is `/mnt/memory/`.